**Stale model ID in the Claude Code CLI**

A stale model ID is an outdated model value left in one of the places where Claude Code lets you set a model. Its symptom in the CLI is that the wrong model keeps coming back, which can accompany the error "There's an issue with the selected model". To fix it, check the places a model can be set in their priority order, and remove the stale value where you find it.